An escape-room company's booking agent uses built-in tools, a connected MCP server and one function that the company's own backend runs. The sign-off screen pops up for built-in actions only, so the agent sometimes waits on a request that staff never see.

The filter is too narrow. In Claude Managed Agents (beta header `managed-agents-2026-04-01`), any of the three tool-use event types can be paused for approval: `agent.tool_use`, `agent.mcp_tool_use` and `agent.custom_tool_use`. What marks a paused call is the field `"evaluated_permission": "ask"` on the event, and that call waits until the client answers it.

The screen should therefore check all three types for that marker. For each match, the client posts a `user.tool_confirmation` event to `/v1/sessions/$SESSION_ID/events`, with the paused event's `id` as `tool_use_id` and a `result` of `allow` or `deny`. Staff or the developer's own rule decide, and calls are denied when nobody is watching.